Managers at a coffee subscription roaster write a sentence of reasoning each time they sign off a security control in Claude. A developer plans to count how many sign-offs lack an explanation, using the event log.

The Activity Feed of Claude's Compliance API cannot supply that count. Its `org_security_control_attestation_updated` activities cover attestations, the values saved for controls on the Security posture page, but they hold neither the comment saved with an attestation nor any mark that one exists.

Edits to a comment cannot be singled out either. Changing a comment takes a new save, and the feed records it like any other save with the same value: the `action` is `renewed`, with `status` equal to `previous_status`. With a `created_at` on or before October 23, 2026 (UTC), such a save can also appear as `changed`. Nothing in the activity says whether the wording was the reason for the save.